**When a new slash command is missing from `/help`**

If `/help` in Claude Code does not list a slash command you wrote, first check that the file is where it belongs:

```bash
ls -la .claude/commands/my-command.md
```

Then run `chmod 644` on that file for permissions, inspect its syntax with `head -n 20`, and restart Claude Code using `claude --debug`. This sequence is the fix offered in the debugging part of `testing-strategies.md`, a reference of the command-development skill in the plugin-dev plugin, anthropics/claude-plugins-official.